**Claude button text**

A Claude button on an MCP connector's authorization server, used for the beta option to sign in with Claude on remote connectors with a Verified listing, can carry any of six phrases:

* Sign in with Claude
* Sign up with Claude
* Continue with Claude
* Log in with Claude
* Link your Claude account
* Link your Claude identity

The list is the same for the required login page button and for the button on the optional page that answers requests with `idp_hint=claude`.